**Troubleshooting Excel dashboards that Claude creates from campaign data**

*Symptom: the dashboard looks like a plain table in the chat.*

You are probably looking at the chat preview, which displays the basic table structure. Working formulas, color-coded cells, formatting and typography are in the real spreadsheet and may not show up in chat. Download the Excel file, open it, and view the full sheet before asking Claude for changes.

*Symptom: the opened file is correct, but patterns are hard to see and the data is hard to filter.*

Send a follow-up prompt that asks Claude for visual polish on the spreadsheet it created. Heat maps show patterns, charts show larger trends, and dropdown menus make filtering easy. For example:

> Enhance the spreadsheet by adding data visualizations (heat maps to show patterns, charts for larger trends) and dropdown menus for easy filtering.

*Symptom: the new dashboard does not match the performance reports from earlier years.*

Attach the older reports in the same conversation and ask Claude to reformat them to the new structure. Claude keeps the original data and insights while it restructures everything to match, so the dashboards become consistent. For example:

> I'm attaching performance reviews from years prior. Reformat these older reports to match the new structure—keep all the original data and insights, just reorganize into the current template format.